**`autoModeEnabled` set to `false`**

`autoModeEnabled`, when set to `false` through device management, began taking effect without a restart in Claude Desktop v5.1231.0 (2026-11-10) on third-party (3P) deployments. The change lands at the app's next configuration check, which happens every 10 minutes by default. At that point, running Cowork tasks and Code sessions leave Auto mode and say so. WSL sessions are the exception.